**Two ways to end a wait for tool approval on Bedrock**

Your client can move a paused session forward by responding to the confirmation request, or it can interrupt the session. Until one of these happens, a session in Claude Managed Agents on Amazon Bedrock (beta) whose tool call needs approval keeps waiting indefinitely. If several calls are pending, send a separate request for every confirmation. Delay has a cost when the sandbox is AgentCore Runtime: the wait can last longer than the session's container and the files it holds.